**Q: I've got a blank file open for my custom categories in the Claude Code Security Reviewer Action and I'm not sure what separates a good entry from a useless one. Any official advice?**

The documentation for `anthropics/claude-code-security-review` gives five best practices for the file that you pass to `custom-security-scan-instructions`:

1. **Be specific.** Describe clearly what constitutes each vulnerability.
2. **Include context.** Explain why something is a vulnerability in your environment.
3. **Provide examples.** Where possible, describe specific attack scenarios.
4. **Avoid duplicates.** Check the default categories so that you don't repeat them.
5. **Keep it focused.** Add only categories that are relevant to your codebase.

For the fourth point, the defaults to check against are Input Validation, Authentication & Authorization, Crypto & Secrets Management, Injection & Code Execution, and Data Exposure.